# Design note: the client owns the timer for the wait tool

**Problem.** An agent built on the Claude Messages API runs slow tools, and the model sometimes has nothing to do until a running call has a result. The wait tool is what the model calls in that situation.

**Declaration.** The tool goes into `tools` from the first request of the conversation, so that `tools` does not change midway. A request must declare it once `messages` holds a `tool_result` whose `status` is `running`, or a later result for the same call.

```json
{"type": "wait_20261101", "name": "wait", "max_wait_seconds": 600}
```

**Limit.** The optional `max_wait_seconds` is the longest that one wait may last, from 1 to 86400 seconds. The model is told the number, but the API does not enforce it and does not wait. The client code must therefore end the wait itself.

**Detecting the call.** The client looks for a `tool_use` block whose `name` is `wait`. Like any `tool_use` block, it has an `id`, an `input` map and a `caller` that defaults to `{"type":"direct"}`. The optional `toolset_name` (1 to 64 characters, pattern `^[a-zA-Z0-9_-]+$`) names the toolset family for calls to toolset members.

**Resuming.** The next request is sent when a result is ready, or when any `timeout_seconds` in the wait call's input or the client's `max_wait_seconds` has passed. That request answers the wait call with its own `tool_result` and sends each ready result under the `tool_use_id` of the call it belongs to.

**Stored history.** If extended thinking is used with these tools, the `thinking` blocks must go back to the API exactly as received. The client keeps each block's opaque `signature` intact across the pause and never parses it, because that value verifies that Claude generated the block.